A help desk technician at a logistics company is on the phone with a branch manager, trying to guide him through Claude's admin pages. The directions aren't matching what the manager describes on his screen, and neither of them knows whether they are looking at the old layout or the redesigned one.

One quick check settles it. Organization settings is getting a new menu on Claude Team and Enterprise plans, and the position of the search box tells the two versions apart. The technician asks the manager to open Organization settings and say where the search box sits. If it is at the top of the page, he has the new menu. If it is inside the menu itself, he doesn't have the new menu yet. The technician can then give directions that fit what the manager sees.